**I thought server-side fallback forgives any setting a backup model can't handle. Why did `speed` get rejected?**

It depends on where the value sits. If `speed: "fast"` is on the request and the fallback model doesn't support it, the attempt runs at standard speed under both betas, `server-side-fallback-2026-07-01` and `server-side-fallback-2026-06-01`. If you write it on a `fallbacks` entry whose model has no fast mode, it's an invalid value on a supported field, and the Claude API still returns a 400 error:

```json
{"model": "<model-without-fast-mode>", "speed": "fast"}
```

Drop the key from that entry. To see which speed was used, read `usage.speed`. It's the only resolved setting that the response reports about an attempt.